# Questions and answers: what Claude Code shows versus what it sends and bills

**I can't see any thinking. Am I still paying for it?**
Yes. All thinking tokens generated are charged, whether collapsed or redacted. Claude Code collapses thinking output by default, and pressing `Ctrl+O` toggles verbose mode, which displays the reasoning in gray italics.

**Why is there no full summary when I expand the thinking?**
In interactive sessions on the Anthropic API, thinking blocks arrive redacted by default. Add `showThinkingSummaries: true` to your settings to have the full summaries available.

**I picked a level above `high` on Opus 5 and turned thinking off. Which effort level goes out?**
On the Anthropic API it is `high`. With thinking disabled, Claude Code substitutes `high` for a higher level on models it knows don't accept that pairing, such as Opus 5.

**I exported `CLAUDE_CODE_EFFORT_LEVEL=auto` so that no level is sent. How do I verify it?**
Run `/effort status` at the prompt. The output `Effort level: auto` confirms that no effort level is sent, while `Effort level: auto (currently <level>)` tells you that one still is. Versions before v2.1.304 printed `Effort level: auto (currently high)` even when nothing was sent, so check your version before you trust that line.

**My version is v2.1.304 or later and I still see "currently". What do I change?**
Lift whichever cap applies to your effort level. For the `maxEffortLevel` setting, remove it or give it the value `max`. For a per-role limit, an organization admin has to raise it to `high` or above, and you then restart Claude Code.